**Before asking for a badge to be removed**

Removing a Claude Academy completion badge can't be undone, and anyone holding its shared link will find that the link no longer works. What survives is the learner's progress in the course, so a fresh badge can be claimed afterward, under a different link. Learners don't yet have a way to perform the deletion themselves. The request goes to support, reached through the support messenger found in the corner of the Academy page.